**Designing the grader for a model eval: keeping the score honest**

In an eval that compares models, prompts or configurations on Claude Platform, the grader is the function that turns a model's output into a score. It may be an exact match, a unit test, an end-state check or an LLM judge. A grader can produce misleading numbers in several ways that have nothing to do with the quality of the model under test.

The first is leakage. The ground truth, meaning the expected answer for each case, has to sit somewhere the model cannot get to. That rules out a file in the sandbox, a repository checked out into the workspace, commit history left behind in that repository, a grader prompt visible to the model, and the open web when the model has a search tool. The separation must be built into the setup. A sentence in the prompt saying "don't look" protects nothing.

The second is a badly balanced reward. Partial credit and penalties together define which behaviour scores best, and that behaviour can turn out to be degenerate. When an attempt that stumbles costs more than a success earns, the winning policy is to do nothing.

The third is the choice of aggregation, the rule that combines per-case scores into one figure. A mean describes typical-case quality well. It describes rare high-stakes behaviour poorly, because a single data deletion or other irreversible action is diluted by many easy cases. Fail-on-any or worst-case aggregation suits those behaviours better.

The fourth is fragility on long outputs. A grader has to process the longest response a model might write without truncating it, timing out or crashing. If it does crash, the row is recorded as `status: error`, since the fault lies with the grader and is no evidence that the model failed.